**Q: How do I stop a slash command from redoing its work if someone runs it twice by accident?**

Make it idempotent, meaning safe to execute repeatedly. The marketplace-considerations reference in the plugin-dev plugin's command-development skill shows a Claude Code command doing this with a flag file, `.claude/operation-completed.flag`. When the file exists, the command prints the completion time stored in it, tells the user to remove the flag and run the command again if a repeat is wanted, and exits. Otherwise it performs the operation and writes the current date into the flag.

```markdown
if [ -f ".claude/operation-completed.flag" ]; then
  ℹ️  Operation already completed

  Completed at: $(cat .claude/operation-completed.flag)

  To re-run:
  1. Remove flag: rm .claude/operation-completed.flag
  2. Run command again

  Otherwise, no action needed.

  Exit.
fi

Performing operation...

[Safe, repeatable operation...]

Marking complete...
echo "$(date)" > .claude/operation-completed.flag
```